**Q: How does the 3-statement-model skill treat currency and covenant risk in its audit?**

Each has its own check category in the 3-statement-model skill from Anthropic's financial-services GitHub repository. The currency consistency check requires the currency to be identified and documented in Assumptions. All tabs must use a consistent currency symbol and scale, and the units row has to match the model currency. The credit metric thresholds check compares metrics with covenant thresholds and flags each one Green, Yellow or Red. It also calls for a summary of any red flags.